Elena's desktop assistant has a status indicator that should track what the session is doing between turns. It goes stale after each answer, because her loop ends as soon as the final result arrives.

The Python Agent SDK can report session state through `SystemMessage`, its dataclass with a `subtype` string and a `data` dict. Elena sets `CLAUDE_CODE_EMIT_SESSION_STATE_EVENTS=1`, then reads `message.data["state"]` on each message whose `subtype` is `session_state_changed`:

```python
async for message in client.receive_messages():
    if isinstance(message, SystemMessage) and message.subtype == "session_state_changed":
        print(message.data["state"])
```

In this fragment, `client` is her `ClaudeSDKClient`. The iterator matters: `receive_response()` stops at the `ResultMessage`, and a `session_state_changed` message can follow that result, so a loop using it can miss the update. Iterating with `receive_messages()` lets her read those messages. The `SDKSessionStateChangedMessage` type lists the states the message can carry.